**Q: Someone told me the Amass Connector isn't only for bench scientists and also covers regulatory, patent and business work. True?**

Yes. Alongside research tasks, the Amass Connector's Claude marketplace listing names five workflows of that kind. Regulatory intelligence covering the FDA and the EMA is one, and drug approval and label comparison is another. For intellectual property work, it lists patent landscape and freedom-to-operate research. On the business side it lists due diligence and competitive intelligence. The last item is aimed at builders: AI agents that require grounded biomedical evidence. One caveat applies to patent work, since PatentCore, the connector's patent dataset, is marked as Preview.